Zero Data Retention (ZDR), under which Anthropic does not store Claude Code prompts and responses after returning them (apart from legal or anti-misuse needs), is not part of the standard Claude for Enterprise plan. It has no switch in the admin settings. ZDR is available to qualified accounts, and Anthropic enables it as a separate step. An organization that requires it should contact Anthropic sales or its Anthropic account team to confirm eligibility.